Fewer round trips are traded for a larger context when a tool hands back more data at a time. Consider a Claude API agent auditing customer accounts: a lookup that takes a list of account IDs, or a search with bigger pages, gets through the work in fewer calls than one record per request. The added results also raise input tokens and fill the context faster. This balance is the lever called returning more per call.